Students of a piano-practice coach built on Claude Opus 5.5 pick a piece and a target tempo at the start of each session, and a teacher can change the coaching style midway. The app currently regenerates its system prompt to reflect both.

That breaks preserved thinking on the Claude API, where a replayed `thinking` block verifies only if everything before it is unchanged. Each kind of content has a better home. The piece and tempo hold for one session, so they go into the conversation's first turn. A later change of instructions goes out as an appended `role: "system"` message, with the original prompt left as sent.

If the change arrives as a file, it may go in a system message only when the developer alone controls that file. Some models, Claude Sonnet 5 among them, do not accept mid-conversation `role: "system"` messages.